**No grandfathering under `allowed_inference_geos`**

`allowed_inference_geos` is enforced in its current state, with no exemption for older pins. In Claude Managed Agents this workspace allowlist decides which `inference_geo` values, the pins on the geography serving an agent's model requests, are permitted. A pin that was valid when the agent was saved or when the session began is not grandfathered after the list narrows. The reason is that workspaces rely on these pins for compliance.